**Extended thinking: supported models**

Model support for extended thinking, the Claude API's deprecated fixed-budget setting that uses `budget_tokens`, covers five model IDs:

- `claude-mythos-preview`
- `claude-haiku-4-5-20251001`
- `claude-opus-4-6`
- `claude-sonnet-4-6`
- `claude-opus-4-5-20251101`

A model without extended thinking rejects thinking type `"enabled"` with a 400 `invalid_request_error`, and the message points the caller to adaptive thinking and `output_config.effort`.